**GitHub Contents API upload in the long-horizon coding agent demo**

The GitHub Contents API serves as a documented workaround in LEARNINGS.md of `anthropics/riv2025-long-horizon-coding-agent-demo`. It uploads workflow files directly to the target repository when `git push` is blocked, which happens in some corporate environments where a git hook, such as a code-scanner hook, refuses pushes to repos that are not on an allowlist. `<GH_OWNER>/<GH_REPO>` is the target repo, `<PATH>` the destination path and `<LOCAL_FILE>` the file being uploaded.

```bash
gh api repos/<GH_OWNER>/<GH_REPO>/contents/<PATH> \
  -X PUT \
  -f message="chore: add file" \
  -f content="$(base64 -i <LOCAL_FILE>)"
```